Mei is building an internal dashboard for a hotel chain, with a "show more" button under a table of skills. Her first attempt counts pages herself and plans to send 2, then 3, then 4 to the Claude API.

The List Skills endpoint, `GET /v1/skills`, pages with tokens. Its optional `page` query parameter is a string, a pagination token for fetching a specific page of results. The value to send comes from the `next_page` field of the previous response.

Mei's first request omits `page`. She stores the returned `next_page` value, here in a shell variable named `NEXT_PAGE`, and sends it when the button is pressed:

```bash
curl "https://api.anthropic.com/v1/skills?page=$NEXT_PAGE" \
    -H 'anthropic-version: 2026-10-21' \
    -H "Authorization: Bearer $ANTHROPIC_API_KEY"
```

Once a response carries `next_page` as `null`, no more results are available and the button can be hidden.